**Where to edit a shared cloud environment**

Even an Owner can't change a shared Claude Code cloud environment through its settings icon in the environment selector, which shows everyone only a read-only configuration summary. A shared environment consists of a name, a network access level, `.env`-format environment variables and a setup script. On Team and Enterprise plans, Owners do the creating, editing and archiving at claude.ai/admin-settings, on the page named **Cloud environments**.